Legal and compliance was the function least often expected to see the biggest impact from AI agents in the coming 12 months, with 20% of survey respondents choosing it. Education and training (36%), HR and recruiting (39%) and finance and accounting (41%) placed above it but still in the lower half of the eight areas listed in the 2026 State of AI Agents Report.